Harvest season at a vineyard cooperative produces paperwork in three places: growers chat with Claude on claude.ai, the member portal calls the Claude API, and the portal's developer works in Claude Code. The developer wants to know whether packaged know-how, and help with Office files, carries over to all three.

Agent Skills, which bundle instructions and optional scripts that Claude uses when relevant, reach every one of these products, but not in the same form. On claude.ai and on the Claude API, both kinds are supported: Anthropic's pre-built Skills for PowerPoint, Excel, Word and PDF, and custom Skills the cooperative writes itself. Claude Code takes custom Skills only, so the four pre-built document Skills are missing there. A yield spreadsheet made with the pre-built Excel Skill therefore belongs in the portal or on claude.ai. Claude Managed Agents can use Skills as well, attached in an agent's `skills` array.